**What interface does a hillclimb adapter have to implement? Base class, registration, required source format?**

The whole contract is one signature: `adapter.load(path) -> dict`. In the hillclimb eval tooling, an adapter reads whatever your run directory looks like, and the renderer turns the resulting state into `report.html`. The dict the adapter returns follows the hillclimb state schema (v2), and the renderer has no opinion about where that data came from. A minimal state with just the required `metrics`, `variants` and `examples` renders fine. The renderer shows optional data that is present, such as reps, splits, judge explanations or attachments, and hides what is absent.